**Why can't I find the Compliance API toggle in Claude Enterprise?**

*Question:* This is odd. I'm an Owner in our Claude Enterprise organization and I can open Organization settings > API just fine, but there's no switch for the Compliance API. My coworker, an Admin, says the page doesn't even show up for her. Is something broken?

*Answer:* Nothing is broken; both of you are seeing what your roles allow. Owners have access to the Organization settings > API page, but the Compliance API toggle is hidden from them because turning the API on or off is reserved for the Primary Owner. Admins get no view of that page whatsoever. Ask your Primary Owner to change the setting, or, if your organization is linked to a parent organization, the parent's Primary Owner (a parent Owner at admin.claude.com > API keys under Centralized Management).